**Q: If my Claude Code hook rewrites what Claude's reply looks like on screen, does that change the conversation history too?**

No. The `MessageDisplay` event runs while assistant message text streams, and its hook can return `displayContent` inside `hookSpecificOutput` to replace the text displayed on screen:

```json
{
  "hookSpecificOutput": {
    "hookEventName": "MessageDisplay",
    "displayContent": "Replacement text shown on screen"
  }
}
```

The change is display-only. Both the transcript and what Claude sees keep the original text, so `displayContent` is suitable for altering presentation but can't be used to edit the recorded message or the version in Claude's context.